A warehouse supervisor has three forklift operator candidates coming in next week. His company uses Claude with Anthropic's human-resources plugin, from the GitHub repository anthropics/knowledge-work-plugins, and he wonders what he must type to get help preparing.

Ordinary wording is enough. The plugin's interview-prep skill, which creates structured interview plans, is triggered by phrases such as "interview plan for", "interview questions for", "how should we interview" and "scorecard for". It also applies whenever the user is preparing to interview candidates. Skills in this plugin are domain knowledge that Claude uses automatically when relevant, unlike its commands, such as `/draft-offer`, which are invoked explicitly with a slash.

The supervisor could write "interview questions for a forklift operator" or "how should we interview these three applicants?" Both requests contain one of the skill's trigger phrases.